"Open this app during a meeting for full features." appears whenever the Zoom plugin's Hello World Zoom App finds that its `runningContext`, returned by `sdk.config()`, is neither `'inMeeting'` nor `'inWebinar'`. In those two contexts the page instead shows meeting details, user details and a share button:

```javascript
html += `<div class="info"><strong>Meeting:</strong> ${meeting.meetingTopic || meeting.meetingID}</div>`;
html += `<div class="info"><strong>User:</strong> ${user.screenName} (${user.role})</div>`;
html += `<button onclick="shareApp()">Share App</button>`;
```

The values come from `sdk.getMeetingContext()` and `sdk.getUserContext()`, and the button's handler calls `sdk.shareApp()`.